A Claude Code plugin installed from the shell with no scope given lands in the `user` scope. To pick `project` or `local` instead, pass `--scope <scope>` or the short form `-s`. The plugin comes from one of the marketplaces you have, and the command that fetches it is `claude plugin install <plugin> [options]`, which can be shortened to `claude plugin i`.

```bash
claude plugin i formatter@my-marketplace -s local
```